In a houseplant-care chat app, a user uploads two leaf photos, reads the reply, then uploads a third photo and asks whether it looks like the others. The developer has been copying the first two photos into every new message, assuming they would otherwise be out of reach.

That duplication is unnecessary on the Claude API. In a multi-turn conversation, new pictures go into later `user` turns as `image` content blocks, added the same way as in the first turn. Claude has access to every image from earlier turns, so the new turn's content needs only the new photo and the question. A follow-up such as "Are these similar to the first two?" works as written.

Each request still resends the full conversation history, and the original `image` blocks remain there in their earlier turns. They do not need to appear a second time in the newest turn.